A newer Claude Code CLI is out, and Yusuf, who maintains the Claude Agent SDK for Python, wants users of the package to receive it. Nothing in the SDK's Python code needs to change, so he is considering a cosmetic commit just to have something to release.

He can skip the fake commit. The `claude-agent-sdk` package bundles the Claude Code CLI, and its release workflow, `.github/workflows/publish.yml`, tracks the package version and the bundled CLI version separately. That separation allows a new package version with an updated CLI to be released without code changes.

Yusuf triggers the workflow manually from the GitHub Actions tab. He sets `version` to the new package version, for example `0.1.5`, and `claude_code_version` to the CLI he wants, such as `2.0.0` or `latest`. Afterwards he reviews and merges the release PR.